Lena maintains a Go crawler in which Claude searches a large site through tools. The history grows long, so she wrote her own step that asks for a recap and splices it over old messages.

Compaction replaces that workaround. With the `compact-2026-09-04` beta, the developer decides when a conversation is compacted: a request carrying the `Compaction` param returns a single `compaction` block, which replaces the messages it summarizes. In the Anthropic Go SDK's tool runner (the loop between Claude and her tools), `CompactBeforeNextTurn()` does this for her. The runner does not add the beta, so Lena passes it herself:

```go
runner := client.Beta.Messages.NewToolRunner(tools, anthropic.BetaToolRunnerParams{
	BetaMessageNewParams: anthropic.BetaMessageNewParams{
		Model:     anthropic.ModelClaudeSonnet5_6,
		MaxTokens: 1024,
		Betas:     []anthropic.AnthropicBeta{anthropic.AnthropicBetaCompact2026_09_04},
		Messages: []anthropic.BetaMessageParam{
			anthropic.NewBetaUserMessage(anthropic.NewBetaTextBlock("Find every page that mentions rate limits.")),
		},
	},
})

runner.CompactBeforeNextTurn(anthropic.BetaCompactionConfigUnionParam{})
```

She places that last call wherever she wants the summary made.